**Sending Apple Events from a sandboxed command on macOS**

When a command running in the Claude Code sandbox on a Mac needs to send Apple Events, the ability has to be opted into. Claude Code 2.1.181, dated June 17, 2026, introduced the setting that allows it. It applies to macOS, sits among the `sandbox` settings, and its full name is `sandbox.allowAppleEvents`.